A software agency builds a travel-planning assistant for a client. Normal traffic goes through the client's Claude API credentials, but the retry path still uses the agency's own credentials from early development. After a refusal, the assistant resends the request to a different model with the credit token it received and gets a 400 `invalid_request_error`:

```text
fallback_credit_token: does not belong to this organization
```

The token is part of fallback credit, a beta feature enabled by the `fallback-credit-2026-07-01` header, which spares a retry on another model from paying to cache the conversation twice. Here the API rejects it because the retry came from another organization than the refused request did.

To redeem the token, the agency must send the retry with the same credentials as the refused request. In this setup, the retry code should use the client's credentials.